**Design note: what Terraform enforces about a federation rule's workspaces**

In the Anthropic Terraform provider, a federation rule (`anthropic_federation_rule`) is enabled in one or more workspaces. Three inputs shape that set. The rule's own `workspace_id` accounts for one workspace. Every `anthropic_federation_rule_workspace` resource adds another. The `applies_to_all_workspaces` flag overrides both when it's `true`: the rule is then active everywhere, regardless of its `workspace_ids` list, and adding or destroying an `anthropic_federation_rule_workspace` changes only that list.

A restricted rule therefore needs `applies_to_all_workspaces` set to `false`, with the rule's `workspace_id` set in that same apply. From then on the `workspace_ids` list defines where the rule is enabled, and the list may contain workspaces beyond the one you named.

Terraform treats changes made by other people asymmetrically.

*Removal is corrected.* When someone disables the rule in a workspace that an `anthropic_federation_rule_workspace` names, the next `terraform plan` reveals it, and the next `terraform apply` turns the rule back on there.

*Addition is accepted.* When someone enables the rule in some other workspace, Terraform takes no action and the rule remains enabled. An ordinary plan reports no changes. Running `terraform plan -refresh-only` exposes the extra workspace in `workspace_ids`, but only until the next apply writes the new list to state, after which no plan shows it.

While `applies_to_all_workspaces` is `true`, both kinds of outside change merely edit the list. To find out who made either change, use the Compliance API, which records each one along with its author.